Five `user.*` types and one `system.*` type make up the events an application can send to a Claude Managed Agents session:

- `user.message` sends a user message.
- `user.interrupt` interrupts a running agent.
- `user.tool_confirmation` approves or denies a tool call paused for approval.
- `user.custom_tool_result` returns a custom tool call's result.
- `user.define_outcome` begins a rubric-graded iterate loop.
- `system.message` appends privileged system-level context for this turn and later ones, on supported models only.

Each of them is sent through `POST /v1/sessions/{id}/events`.